**Which files come out of the first two initiating-coverage tasks, and is a summary included?**

Each task yields exactly one file and no summary. The initiating-coverage skill, found in the equity-research plugin of Anthropic's financial-services repository, tells Claude to name them this way:

```
Task 1: [Company]_Research_Document_[Date].md
Task 2: [Company]_Financial_Model_[Date].xlsx
```

For both tasks the instruction reads "DELIVER ONLY THIS 1 FILE. NO completion summaries, no extra documents." The skill is equally strict about cutting corners inside those files. In Task 1, Claude is told not to abbreviate sections to save time or skip required ones. In Task 2, it is told not to create simplified or abbreviated versions or skip any of the six essential tabs.